**Preserved thinking page and observed API behavior**

Anthropic's Preserved thinking documentation page states rules for conversations that switch models, and observation on the Claude API matched those rules. The observations used four models: `claude-opus-5`, `claude-opus-5-5`, `claude-fable-5` and `claude-fable-5-1`. They covered both modes of `prefix_mismatch_behavior`, namely `"error"` and `"drop_block"`. The page's section "Which model switches keep the reasoning on the Claude API" lists which models read which `thinking` blocks.